**`github`, `url` and `git-subdir` plugin sources: default versions**

`github`, `url` and `git-subdir` are `source` types for a plugin's marketplace entry in Claude Code. When neither the plugin's manifest nor its marketplace entry sets `version`, a plugin with one of these sources is versioned by the source's commit SHA, shortened to 12 characters. A `git-subdir` version additionally carries a hash of the subdirectory path. A plugin listed by relative path inside a Git-hosted marketplace is handled similarly: its version is the commit SHA of the installed directory.